Ownership decides which API keys get deleted while migrating a `limited` cloud sandbox in Claude Managed Agents (beta). For a key other than a Claude Code routine token, call the Claude API from outside the sandbox and compare the `anthropic-organization-id` response header with the **Organization ID** of the organization running the session. A match means the key stays for now and is removed later in a separate job. A mismatch means another organization owns it, unless that owner is a trusted organization. Keys with another owner are the target of the step called "Remove other organizations' keys."